**Tool definitions generated by the MCP Python SDK**

A tool definition is what Claude receives in place of an MCP tool's Python code, which Claude never sees. The MCP Python SDK builds it from the function: the function name supplies `name`, the docstring supplies `description`, and the type hints supply the types in `inputSchema`, the list of inputs Claude can send. For example:

```python
async def find_available_rooms(day: date, hour: int, people: int = 1) -> dict[str, Any]:
    """Find rooms that are available for one hour and seat enough people."""
```

This yields `"name": "find_available_rooms"`. Claude depends on all three parts to call the tool correctly, so each must be clear.